**Q: When did the self-hosted Agent Proxy for Claude Code come out, and is it a finished release?**

Anthropic announced the self-hosted Agent Proxy for Claude Code on December 18, 2026, and it announced the proxy as a beta. The changelog entry on claude.com carried the title "The self-hosted Agent Proxy for Claude Code is now available in beta." The proxy is a Linux program that an organization runs in its own network, where it sits between self-hosted Claude Code sessions and the services that they call. At the announcement, the beta was open to eligible Team and Enterprise organizations that ran Claude Code on self-hosted runners and had Claude Tag set up.